**The inventory system asks for a key**

A furniture retailer's developer wants Claude to look up stock levels in a warehouse system that rejects any call without an API key. His plan has two steps: permit the hostname, then paste the key into the channel whenever Claude needs it.

Claude Tag has a better fit. When a service needs a key or password, add a credential to the Claude Tag Bundle instead of a domain entry. A domain entry is a rule that allows or blocks requests to named hosts, and allowing suits services that need no credential, such as a status API. The hostname step is unnecessary as well, because requests that a credential matches need no domain entry. The Claude Tag API, which manages these settings, is in beta and available to Claude Enterprise organizations only.